A product team ships a new notifications service next week, and it has no alerts. The developer asks whether Claude can watch it until real monitoring exists.

Anthropic's oncall-kit has no standing routine for new services, because detection is always deterministic. Instead, before or at launch, someone posts this request from `templates/routines.md` in the channel:

```
@Claude {{service}} launches soon and has no alerts. Propose conservative
starter rules — borrow thresholds from our closest existing service's
mined values plus standard defaults — paste-ready for {{alerting tool}},
for a human to install before launch.
```

Claude proposes conservative, paste-ready rules, with thresholds borrowed from the closest existing service's mined values plus standard defaults. A human installs them in the alerting tool. From the first real incident onward, the post-incident loop tunes them: triage asks "would a rule have caught this earlier?", and the alert-coverage report supplies the rest.